**My team is split across time zones. How does Audience Strategies keep everyone on the same material when working with Claude?**

Audience Strategies has a five-person team working across the UK and Australia on the annual "State of Electronic Music" report, and it relies on Claude Projects, which are shareable projects containing knowledge files. Team members use them as shared knowledge bases, with all source materials live-linked from Google Docs. According to Anthropic's case study on the company, this setup eliminates version control issues and ensures that everyone works from the same dataset.